Before writing his first automation script for Claude Code, a game developer named Olek asks three practical questions: where will the script run, how will it learn what just happened, and how does it report a decision back?

Anthropic's December 11, 2025 article on configuring hooks answers all three. A Claude Code hook, meaning a custom shell command that fires on a session event, executes in the user's local environment with the user's own permissions. It receives information about the triggering event via stdin, and it communicates back through exit codes and stdout. Olek's script therefore reads the event details from standard input and responds with its exit code and printed output. According to the article, this arrangement gives precise control over Claude Code's behavior without modifying the tool itself.